The policy-monitor skill in the ai-governance-legal plugin, part of the GitHub repository anthropics/claude-for-legal, has a sweep mode that looks for drift between a company's AI policy and its actual practice. In that mode it tells Claude to read four kinds of saved output: AI Impact Assessments (AIAs), triage results whose outcome was CONDITIONAL or APPROVED, vendor AI reviews that were signed or approved, and updates to the use case registry.